Duc writes automated tests for a logistics firm's backend. One service asks Zoom for access without any person involved, and he wants to fake Zoom's reply in his tests, so he needs to know what that reply looks like.

The service uses Server-to-Server OAuth, Zoom's method for server-side automation with no user interaction. The authentication reference in the partner-built Zoom plugin for Claude, part of Anthropic's knowledge-work-plugins repository, shows this example response to the token request:

```json
{
  "access_token": "eyJ...",
  "token_type": "bearer",
  "expires_in": 3600
}
```

The example is JSON with three fields. `access_token` holds the token itself, shortened in the example to `eyJ...`. `token_type` has the value `"bearer"`, and `expires_in` has the number `3600`. Duc can model his fake reply on these field names and values.